**"Anthropic managed" versus "Google managed" for Claude on Google Cloud: just labels, or is there a practical difference?**

The labels mark who operates the service, and concrete differences come with that.

Claude Models on Google Cloud (Anthropic managed) is operated by Anthropic. Claude Managed Agents is available there, and Messages and Token Counting requests can reach 32 MB.

Claude Models on Google Cloud (Google managed) is partner-operated and caps requests at 30 MB. It is not among the platforms listed for Claude Managed Agents.

As an example, a 31 MB Messages request is within the Anthropic managed limit and over the Google managed one. Each platform's documentation gives the current size limits, along with which features are available and when.